A test-generation tool for mobile apps has Claude write whole test files through a `write_tests` tool. For large screens, the collected input sometimes ends in the middle of a line, with no closing quote or brace.

The first thing to check is the response's stop reason, the value that says why generation ended. A streamed Claude API response that ends with `max_tokens` can cut a tool parameter off midway. With fine-grained tool streaming on (`eager_input_streaming: true`), the API sends input without buffering or validating it, so such a cutoff is one way the client ends up holding incomplete JSON.

The developer accumulates the fragments, guards the parse and reads the stop reason. When it is `max_tokens`, the choice is to retry the request with a higher `max_tokens` or to repair the partial input.